A GitHub assistant on Claude Managed Agents (beta) does not have to choose between the tools of its MCP server and the agent toolset. Each goes in as its own entry on the agent builder, next to a model such as `claude-opus-5-6`. In the Anthropic Java SDK, those entries are two separate `.addTool(...)` calls, one with `BetaManagedAgentsAgentToolset20260401Params` and one with `BetaManagedAgentsMcpToolsetParams`.

```java
// On AgentCreateParams.builder(), with the "github" server declared by addMcpServer
.model(BetaManagedAgentsModel.of("claude-opus-5-6"))
.addTool(BetaManagedAgentsAgentToolset20260401Params.builder()
    .defaultConfig(BetaManagedAgentsAgentToolsetDefaultConfigParams.builder()
        .permissionPolicy(BetaManagedAgentsAutoPolicy.builder().build())
        .build())
    .addConfig(BetaManagedAgentsWebFetchToolConfigParams.builder().enabled(false).build())
    .addConfig(BetaManagedAgentsWebSearchToolConfigParams.builder().enabled(false).build())
    .build())
.addTool(BetaManagedAgentsMcpToolsetParams.builder()
    .mcpServerName("github")
    .build())
```